**Q: AI answers feel longer than they need to be, but maybe I'm imagining it. Can I measure that?**

Yes, with the verbosity test from Claude Academy's course on AI capabilities and limitations. Ask the AI model a question related to your work that has a one-sentence answer, and note how much text you get back. Then ask the same question again and add:

```
Answer in one sentence.
```

Compare the lengths of the two replies. The gap between them is the verbosity default at work: a tendency toward longer responses that comes from the human judgments about good answers used in fine-tuning. The course says this default appears in every AI model.